A new `axt-verify` release that rebuilds a new leaf version (log entry format) should be installed as soon as it is published, because your Access Transparency transparency log (beta) can start writing that version at any time afterward.

```bash
go install github.com/anthropics/axt-verify/cmd/axt-verify@latest
```

Upgrading before the log switches is safe, since newer releases also rebuild earlier leaf versions. A verifier you maintain yourself needs the new version's fields and the rule for which entries to rebuild in place before the switch.